**Can I hand Claude a link to a hosted PNG when I call it through Claude Models on Google Cloud (Google managed)? And could it fetch a page for me while it's at it?**

Neither works there. Claude Models on Google Cloud (Google managed), the offering that Google operates as part of Agent Platform, has two gaps in input sources: URL sources for images and documents aren't accepted, and the Files API isn't available.

Page fetching falls under a second gap. Three server-side tools are unsupported on this offering: web fetch, code execution, and advisor. Web search is a different tool from web fetch, and the web search tool is supported, along with the bash, browser use, computer use, memory, and text editor tools.